# `.run()` and `.handle_item()` compared

The Anthropic Python SDK's `client.beta.environments.work.worker(...)` composes the loop for a self-hosted managed-agent environment, which acts as a queue of work items. The loop polls, sets up the workdir and downloads the session agent's skills, runs the tools while heartbeating the work-item lease, force-stops on exit, and repeats. The worker can be started in two forms.

| | `.run()` | `.handle_item()` |
|---|---|---|
| Lifetime | Long-lived | One work item |
| Who claims the work | Your own poller process | Something else, beforehand |
| Configuration | `environment_id`, `environment_key` and `workdir`, on an `AsyncAnthropic(auth_token=environment_key)` client | The `ANTHROPIC_*` env vars |

The Modal demo in anthropics/claude-quickstarts (`managed-agents/self-hosted-sandboxes/modal/`) uses the per-item form. It splits the job across two files: `modal_sandbox_webhook.py`, a Modal app that a webhook triggers to start one Sandbox per session, and `sandbox_runner.py`, which runs inside each Sandbox. The runner's `.handle_item()` call builds the session's tool context, tries to place skills in `/workspace/skills/<name>/`, runs a `SessionToolRunner`, and force-stops the item when it exits. With the demo's defaults the skill download fails, since the skills API takes only the environment key. The Daytona demo carries an identical copy of `sandbox_runner.py`.

Tools are configured on `worker(...)` itself, which accepts the same tool type as `client.beta.messages.tool_runner`. Its `tools` argument is a factory that is called once per claimed session and receives that session's `AgentToolContext`. Inside the factory, `beta_agent_toolset_20260401(env)` from `anthropic.lib.tools.agent_toolset` returns the defaults, which can be filtered or extended with a custom tool decorated with `@beta_async_tool` from `anthropic.lib.tools`.